**Answering a workflow thread's tool calls from one connection**

When a thread in a Claude Managed Agents (beta) workflow run makes a tool call that waits on your client, you don't need that thread's stream to notice. The server cross-posts such calls the way it does for every child thread, and they land beside the run threads' lifecycle events and the `workflow_run.*` events. Seeing the prompt given to a run thread is different, since that event remains on the thread's own stream. Everything else named here arrives on the session-level stream, known as the primary thread.